**I can see Mythos models in several clouds' effort tables. Surely that includes Claude Mythos Preview?**

It doesn't. Claude Mythos Preview is a distinct entry from Claude Mythos 5.2, Claude Mythos 5.1 and Claude Mythos 5, and those numbered models are the ones you are seeing on cloud platforms.

Effort, the control over how many tokens Claude uses in a response, is supported for Claude Mythos Preview on the Claude API, through both the Messages API and Managed Agents. The model appears in none of the effort lists for Amazon Bedrock, Amazon Bedrock (bedrock-runtime), Claude Platform on AWS, Claude Models on Google Cloud (either offering) or Microsoft Foundry (either hosting). To set effort on Claude Mythos Preview, plan on the Claude API.